Worried that each agent run would vanish once it finished, the developer of a podcast show-notes tool wrote a script that copies every conversation into a text file immediately. The tool runs on cloud sandboxes in Claude Managed Agents (beta, header `managed-agents-2026-04-01`), where a finished run's transcript does not disappear by itself.

A run in Managed Agents is a session, and sessions are stateful resources. A session's transcript stays until the developer deletes it, so removing old transcripts is a step the developer has to take.

The data-handling status matches this behavior. Managed Agents is not eligible for zero data retention (ZDR). The single exception is self-hosted Managed Agents under Legacy ZDR, which does not describe the podcast tool's `type: cloud` environment.